# Signal and response: what to do when an MCP tunnel change goes wrong

This table covers changes to a running Claude Enterprise MCP tunnel. Kubernetes rows apply to Helm, Argo CD and `kubectl apply` installs. Docker Compose commands run in the install's deployment directory, where `mcp-proxy` is the proxy container and `tunnel-client` is the tunnel client container.

| Platform | What you see | Response |
|---|---|---|
| Kubernetes | New pods never turn Ready (connected to Anthropic) | Fix what stalled the rollout at once. Any old pods left serve only until their next restart. |
| Docker Compose | The proxy log lacks `mcp-proxy listening` | Run `docker compose stop tunnel-client` so the host takes no requests, correct the error, and rerun the full recreate command below. |
| Docker Compose | `docker compose logs tunnel-client` lacks `relay authenticated` | The client check failed. Find the cause among the tunnel client errors. |
| Docker Compose | The same log contains `at capacity` | The check failed, even if `relay authenticated` is present. |

The recreate command for Docker Compose:

```bash
docker compose stop tunnel-client &&
  docker compose up -d --force-recreate mcp-proxy tunnel-client &&
  sleep 5 && docker compose logs mcp-proxy
```

One Kubernetes failure has no row, because no rollout check comes early enough to catch it. The egress policy, like any other `networkPolicy` value, is enforced on the pods already running as soon as it is applied. A mistaken egress rule therefore cuts their connections first. Examine that kind of edit before applying it.

When the checks pass on either platform, test the tunnel with a tool call. Skip that test only when the change is a step within another procedure.